**What a `hillclimb` search costs to run**

Running the Claude API skill's `hillclimb` command, an automated search over effort, model and prompt changes, is itself an expense. In Anthropic's first tau2-bench retail search, which moved from Claude Opus 5 to Claude Sonnet 5, evaluation runs cost $179 USD and the search's own tokens cost $228 USD. The second search, starting from Claude Sonnet 5, used about 19 evaluation runs and $120 USD.